An analyst ranking connectors by adoption in a Claude Enterprise organization does not have to fold three spellings of the Atlassian connector together by hand. Whether a source calls it `Atlassian MCP server`, `mcp-atlassian`, or `atlassian_MCP`, the reported name is the same short string, `atlassian`. This merging is the connector name normalization that the Claude Enterprise Analytics API applies in its connector usage endpoint.